**Pre-launch checklist: EFS on Claude Platform on AWS**

Work through these items before production traffic reaches a workspace that uses Enterprise Frontier Safeguards (EFS) on Claude Platform on AWS. EFS is a beta Zero Data Retention offering for eligible organizations, and it depends on customer-owned storage: a bucket in your own cloud account.

- [ ] **The bucket is in Amazon S3.** This platform supports no other provider for it. Google Cloud Storage is an option only on Claude Platform, which accepts either provider, and on Claude Models on Google Cloud (Anthropic managed), which requires it.
- [ ] **Each bucket has separate deployment code.** One AWS account can hold more than one connected bucket, provided every bucket has a dedicated CloudFormation stack or a dedicated Terraform folder.
- [ ] **Every workspace points to its intended bucket.** Workspaces may use different buckets here, as they may on Claude Platform, and the selection is made per workspace in the Claude Console. Don't assume the same freedom for Google Cloud Storage, where Anthropic limits the number of buckets and workspaces and the account team should be consulted first.
- [ ] **Any customer-managed encryption key comes from AWS KMS.** That is the key service available on this platform. The counterpart on Claude Models on Google Cloud (Anthropic managed) is Google Cloud KMS.
- [ ] **Access Transparency has been checked workspace by workspace.** The feature records access to your data by Anthropic personnel, within what it covers. On Claude Platform on AWS it turns on for a single workspace at a time, so seeing it active on one says nothing about the others.